**`~/Library/Logs/Claude-3p/`**

`~/Library/Logs/Claude-3p/` is the logs directory of Claude Desktop on third-party (3P) on macOS, separate from the macOS application-data directory at `~/Library/Application Support/Claude-3p/`. Windows and Linux are arranged differently: the logs are kept under the application-data directory, which is `%LOCALAPPDATA%\Claude-3p\` on Windows and `~/.config/Claude-3p/` on Linux.